**Thinking between tool calls on Claude Platform**

Thinking, the Claude Platform feature through which Claude reasons, can be combined with tools so that an agent reasons between one tool call and the next. Anthropic illustrates this with a small inventory agent, built in the example "Build an agent that thinks across tool calls." That agent also keeps its reasoning from turn to turn, which is the other capability the example demonstrates.